**Why does my ip-legal cease-desist draft have bracketed CITE markers and little tags after the authorities?**

Those are deliberate. The cease-desist skill in the ip-legal plugin of Anthropic's claude-for-legal repository keeps a citation as a placeholder unless the user provided the cite or a research tool returned it:

```
[CITE: Lanham Act §32, 15 U.S.C. §1114]
```

It also tells Claude to tag every citation with where it came from, and never to strip the tags: `[Westlaw]`, `[user provided]`, `[model knowledge — verify]` or `[web search — verify]`. You will see placeholders in the letter's legal basis, which draws as applicable on Lanham Act §32, §43(a), 17 U.S.C. §501, state UCL or contract provisions.